**Does `async_tools` have a place on a Claude Managed Agents deployment, or is it strictly a session field? Same question for vault credentials.**

Both belong in a CreateDeployment body in the Managed Agents beta. A deployment, which fires sessions on a schedule, supports optional session config the same way CreateSession does, including `resources`, `vault_ids` and `budget`. Its body can also carry a `name` and `async_tools`:

```json
{
  "name": "Weekly repo review",
  "agent": "agent_abc123",
  "environment_id": "env_abc123",
  "async_tools": { "type": "enabled" },
  "vault_ids": ["vlt_abc123"],
  "initial_events": [
    { "type": "user.message", "content": [{ "type": "text", "text": "Review the auth module." }] }
  ],
  "schedule": { "type": "cron", "expression": "0 20 * * 5", "timezone": "America/New_York" }
}
```

The vault IDs supply credentials for MCP auth and environment variables.